Mei owns a Claude for Government organization of several hundred people and wants to invite the heaviest users to share tips at a brown-bag lunch. One likely candidate transferred in from another organization last month, and his numbers look oddly small.

The **Top users** table on the Analytics page lists the users with the most tokens in the selected time window, and each person's figures combine their usage across all products. Up to 100 users are listed individually. Beyond that, a note says how many more are not listed.

The transferred employee's low total has a simple cause: usage from before a person's move stays with the organization they left, so Mei sees only what he has used since joining hers. To list more than 100 users, she can use the **Breakdown** tab (in beta) or the Analytics API.